**Model IDs that work with Claude structured outputs**

*Is this limited to the newest models? We run Haiku 4.5 and Sonnet 4.6.*

Both of yours are supported. The supported IDs for Claude structured outputs, by family, are these:

- Fable: `claude-fable-5-2`, `claude-fable-5-1`, `claude-fable-5`
- Mythos: `claude-mythos-5-2`, `claude-mythos-5-1`, `claude-mythos-5`, `claude-mythos-preview`
- Opus: `claude-opus-5-6`, `claude-opus-5-5`, `claude-opus-5`, `claude-opus-4-8`, `claude-opus-4-7`, `claude-opus-4-6`, `claude-opus-4-5-20251101`
- Sonnet: `claude-sonnet-5-6`, `claude-sonnet-5-5`, `claude-sonnet-5`, `claude-sonnet-4-6`
- Haiku: `claude-haiku-5-5`, `claude-haiku-4-5-20251001`

Your Haiku 4.5 model appears under the dated ID `claude-haiku-4-5-20251001`, while Sonnet 4.6 is `claude-sonnet-4-6`. Keep in mind when debugging that some causes of schema problems differ on Claude 5.5 and earlier models.